**Three clouds, one tracing runbook?**

*Our teams reach Claude through Microsoft Foundry, both Amazon Bedrock variants and the Google managed offering on Google Cloud. I own the observability runbook. Do I have to describe different OpenTelemetry coverage for each?*

One description of API coverage fits all four. Microsoft Foundry, Claude Models on Google Cloud (Google managed), Amazon Bedrock and Amazon Bedrock (bedrock-runtime) have the same OpenTelemetry support: the Messages API has the status "Available" on all models, and it is the only API listed. OpenTelemetry is the vendor-neutral tracing standard that records each step of a request, such as a model request, as a span. Add a note to the runbook that Managed Agents has no entry on these four platforms. It is listed on the Claude API, Claude Platform on AWS and Claude Models on Google Cloud (Anthropic managed).